**I'm updating our error-mapping table for the Anthropic Java SDK. When did `sandbox_egress_restricted`, `image_dimensions_too_large`, `api_key_requester_unconfirmed` and `user_profile_cleared` show up, and where do they apply?**

They span four releases of the Anthropic Java SDK. `sandbox_egress_restricted` appeared twice: version 3.7.0 (2026-11-09) added it to Admin API write methods, and version 3.11.0 (2026-11-19) added it to Admin API plugin methods. The `image_dimensions_too_large` error code arrived in version 3.12.0 (2026-11-20).

The last two codes shipped together in version 3.15.0 (2026-11-30). That release added `api_key_requester_unconfirmed` to the Admin API and `user_profile_cleared` to workspace updates. A project on 3.15.0 or later includes all four codes, with `sandbox_egress_restricted` on both groups of Admin API methods.